**After killing the processes I still see a pod with the same name. Did it fail, and what does pulling the plug on the node cost? Self-hosted Claude Managed Agents on Kubernetes.**

The name alone proves nothing, because a new pod can reuse it. Check the status:

```bash
kubectl -n cma get pods -l anthropic.com/role=sandbox -o wide
```

If the pod no longer shows `Terminating`, that check passes. If it still does, its code can still run, with no time limit when the node isn't `Ready`. Powering off the node's machine stops it, at a price: the node's other pods end too, their commands can run again, and every session on the node waits until it's repaired or deleted. When you can't wait, power off the machine first and delete the node only afterward.